# Decision guide: which guest setting to choose in Claude Tag

Claude Tag disables Claude by default in every Slack channel that includes a Slack guest. One setting changes that: **How should Claude work in channels with guests**. It also decides whether Claude answers in Slack Connect channels, which are shared with another company. It is in the **Access** group on the **Advanced** tab under **Claude's access > Channels**, on the **Slack** page and on each workspace's and channel's page.

**Keep Restrict, the default, if Claude shouldn't answer there.** Claude doesn't reply. A mention gets a short notice that it doesn't respond in channels that include guests, with a link to the setting. Slack Connect channels get no notice.

**Choose Channel only if Claude should answer without the wider setup.** While a guest is present, Claude runs with channel-only access, which leaves out what the channel would inherit from the workspace and organization. The channel's own instructions still apply.

**Choose Full access if Claude needs everything the scope gives it.** Bundles, connectors and instructions from the workspace and the **Slack** page apply, along with repositories, memory and skills.

Whichever value you pick, guests can read what Claude posts in the channel.

**Choose the scope.** A value covers every guest channel under the page where you set it. A channel with no value of its own shows **Inherit** and follows its workspace or the **Slack** page. Set the value on a channel's page to open that channel alone.

**Check your role.**

| Change | Who can make it |
| - | - |
| **Restrict** or **Channel only** | Owner or Claude Tag admin (a permission an Owner can delegate on the Enterprise plan) |
| **Full access**, or back to **Inherit** | Organization Owner only |